**I left banking recently and I'm curious: I heard Rogo has ex-bankers working directly with its AI engineers, not just advising from outside. True?**

That's accurate. Rogo, which builds an AI platform for finance, has an entire team of former bankers, investors, and research analysts embedded alongside its AI researchers and engineers. Head of Product Strib Walker told Anthropic that the purpose is to close the gap between output that looks right and output that is actually right. The two groups work together in four areas: model evaluation, prompting, artifact pipelines, and workflow design. Walker described the collaboration as "mapping how the work is actually done on the desk onto what frontier models like Claude can do."